During a permissions review at a solar-installation firm, an engineer checks the IAM principal used by the process that runs a quote-calculation agent's tools. The firm uses Claude Platform on AWS. The principal has one policy attached, `AnthropicSelfHostedEnvironmentAccess`, and the ticket asks whether the setup is finished.

It isn't yet. That process is a self-hosted worker for Claude Managed Agents (beta), and on Claude Platform on AWS its IAM principal needs two AWS Security Token Service (AWS STS) actions on top of the managed policy:

- `sts:GetWebIdentityToken`
- `sts:TagGetWebIdentityToken`

You grant both in a policy that you write yourself. The engineer should therefore leave the managed policy attached, author a second policy that grants the two STS actions, and apply it to the same principal that the worker runs as.